Mei manages events for a chamber of commerce and has several scenarios in her Make account. Ahead of the annual gala she needs to switch one off, change another and start a third, and she wonders whether she can do all of that from Claude.

The Make plugin for Claude lists ten scenario tools:

```
scenarios_list
scenarios_get
scenarios_create
scenarios_update
scenarios_delete
scenarios_activate
scenarios_deactivate
scenarios_run
scenarios_interface
scenarios_set_interface
```

Going by their names, `scenarios_deactivate` and `scenarios_activate` match turning a scenario off and on, `scenarios_update` matches changing one, and `scenarios_run` matches starting one. The remaining six cover listing, fetching, creating and deleting scenarios, plus `scenarios_interface` and `scenarios_set_interface`. Scenarios have more tools than any other object in the Make plugin's list.